`managed-agents-2026-04-01` is the beta header for Claude Managed Agents. It covers custom tools in self-hosted sandboxes, where a worker in your sandbox runs tools that you implemented. The feature has beta status, and it is offered in beta on two listed platforms: the Claude API and Claude Platform on AWS.